Tired of copying keys between environments, a developer at an orchard-management startup would like the harvest-planning agents to reach Microsoft Foundry as an Azure identity. They run on a self-hosted Claude Managed Agents server with `inference.provider: foundry`.

Microsoft Entra ID covers this, and it is selected by omission: keep `ANTHROPIC_FOUNDRY_API_KEY` unset. The server then obtains a token for one of three kinds of identity:

- a managed identity
- a workload identity on Azure Kubernetes Service
- a service principal, described by `AZURE_TENANT_ID`, `AZURE_CLIENT_ID`, and `AZURE_CLIENT_SECRET`

Whichever kind is used, it must hold an Azure role on the Foundry resource that permits calls to the resource's model deployments. For a Kubernetes install, the server chart passes no Azure variables, so workload identity is the route there, with `server.azureWorkloadIdentity` set to `true` on Azure Kubernetes Service.